# Design note: how an MCP client reaches data under SEP-990

**Context.** SEP-990, a Model Context Protocol (MCP) proposal created on 2025-06-04, defines an extension for corporate environments. Its goal is secure, interoperable authorization of MCP clients that makes use of the identity infrastructure an enterprise already runs, namely its identity provider (IdP). This note covers the MCP side of the flow, starting from the moment the client holds an ID-JAG, the credential that the IdP hands to the client.

**Two MCP servers, two jobs.**

| Server | The client sends | The server returns |
| - | - | - |
| MCP authorization server | A token request with the ID-JAG | An MCP access token, after validating the ID-JAG |
| MCP resource server | An MCP API call with the access token | An MCP response with data |

**Order.** The authorization server comes first, because the calls to the resource server carry the access token that it issues. Validation of the ID-JAG is the authorization server's task in this flow.

**Repetition.** The exchange with the resource server is a loop. With the MCP access token in hand, the client calls the MCP API repeatedly, attaching that token, and each call is answered with data. The ID-JAG is presented in the token request, while the API calls use the access token.

**Prior work.** SEP-990 cited a complete end-to-end implementation of the flow, located at https://github.com/oktadev/okta-cross-app-access-mcp, and it mentioned that MCP implementations with some partners were in progress.